An IT buyer at a logistics firm is comparing meeting tools and wants to know which company's model sits behind the assistant in Zoom. She assumes there must be a single provider.

There is more than one. Zoom, which describes itself as an AI-first work platform, runs what it calls a "federated approach": it uses Anthropic's Claude in addition to other third-party models. These models together power Zoom AI Companion, the company's AI assistant. Anthropic published a case study on this arrangement, filed under the Claude Platform and titled "Zoom AI Companion boosts user engagement and satisfaction with Claude." The buyer can therefore note that Claude is one of several models in AI Companion, and that it helps with features such as meeting recaps, Zoom Docs and meeting preparation.